Custom Language Models (CLMs), Sentiment Analysis and Content Classification are three functions in Humach's mAI Pilot customer experience platform, powered by Claude in Amazon Bedrock. CLMs process and index client-specific content to create tailored knowledge bases for digital and human agents. Sentiment Analysis examines customer interactions for insights on sentiment and satisfaction. Content Classification categorizes and organizes large volumes of customer and business data for retrieval and analysis.